**Q: If I self-host the sandbox for Claude Managed Agents, I assume I have to write my own shell and file tools from scratch?**

You don't. The SDKs include the standard implementations, and one function returns them: `beta_agent_toolset_20260401(env)` in Python, `betaAgentToolset20260401(ctx)` in TypeScript, and `agenttoolset.BetaAgentToolset20260401(env)` in Go. The argument is an `AgentToolContext`, the object that defines the working directory and path policy for tool calls.

The function returns six tools: `bash`, `read`, `write`, `edit`, `glob` and `grep`. In Python, both the function and `AgentToolContext` are imported from `anthropic.lib.tools.agent_toolset`. You can give the returned list to the session tool runner, which runs one session's tool calls. Managed Agents is in beta.